**Why does yesterday's session still have the tool I switched off this morning?**

*Risk detection flagged our self-hosted Claude Managed Agents agent, so I trimmed its tool list. An older session seems untouched.*

It is untouched. Each existing session keeps the tools that it started with, so editing the agent doesn't reach it. A complete fix covers two more places.

The first is the agent's existing sessions. Interrupt any that are running, then update the tools of each session or archive it. Archiving can't be undone, and an archived session can lose its files.

The second is anything tied to the earlier configuration: update any coordinators and clients that pin the agent's old version.